**Questions and answers: checks in the tres-erp-rule-suggestions skill**

The tres-erp-rule-suggestions skill in the TRES Finance plugin for Claude Code helps create ERP rules, which map crypto transactions on Tres Finance to accounting entries.

*What gets resolved before rules are proposed?*
Among other topics, noise and gaps. The skill has Claude show noise candidates such as SPAM and IGNORED with transaction counts, so the user can pick which to ignore. Claude also flags assets that lack an inventory account and tags that lack a matching chart of accounts entry. Unknowns are settled first, and rules are not presented with `?` placeholders.

*Can existing rules be removed?*
Yes, after confirming with the user. Claude fetches `erp { customRules }`, reads each rule's `identifier` field, and calls `mutation { deleteRule(identifier: "rule_id") { status } }` for every rule to be deleted.

*What data is fetched before rules are applied?*
Before calling the `upsertRule` mutation, Claude pulls enrichment data from the `erp(limit: 1)` GraphQL query. It requests `assetClassNames { id name symbol isVerified assetClassId }`, `wallets { id address name parentPlatform }` and `allAccounts { name value type }`.

*How is the result checked afterward?*
Step 7.5 is optional but recommended. Claude asks: "Rules are applied. Want me to export a fresh presync report to validate the journal looks correct?" A presync report shows how the current rules map transactions to accounts. In it, Claude looks for `no_account_matched` at 0, which means full coverage, and for clearing accounts with near-zero net. It also checks that no unexpected accounts appear and that the default catch-all rule handles a reasonable volume, made up only of edge-case transactions.